A yes-or-no column named "allowed" works well in a wedding-planning marketplace's record of vendor websites configured for Claude in Slack, until one log record fits neither answer.

Claude Tag domain entries come in three kinds, and the `action` field of the Activity Feed's rule events (`ccr_agent_proxy_rule_created` and `ccr_agent_proxy_rule_updated`) names the kind:

| `action` | Domain entry |
| --- | --- |
| `allow` | An allow entry |
| `deny` | A block entry |
| `require_approval` | An entry that requires approval |

The developer should store the value itself and match on `deny` for block entries. Each event describes the entry after the change, so a switch from `require_approval` to `allow` is found by comparing it with the previous event that has the same `rule_id`. The feed records changes while the Compliance API is on. The Claude Tag API is in beta for Claude Enterprise organizations only.